**`.type` on session events is a Symbol (Anthropic Ruby SDK, Managed Agents beta)**

Every event read from a Claude Managed Agents session stream has a `.type`, and the Ruby SDK hands it back as a Symbol. Write the value as `:"agent.message"`; the String `"agent.message"` is the wrong thing to compare against. The usual loop dispatches with `case event.type` and `in` patterns, and finishes with an `else` branch so that event types the program doesn't care about are ignored.

```ruby
stream = client.beta.sessions.events.stream_events(session.id)

stream.each do |event|
  case event.type
  in :"agent.message"
    event.content.each { |block| print block.text }
  in :"session.status_terminated"
    break
  else
    # ignore other event types
  end
end
```